Capacity limits for Claude Fable 5 come down to two numbers. Its context window is 1M tokens, and its maximum output is 128K tokens, a figure that describes the synchronous Messages API. As for modalities, Claude Fable 5 takes text and images as input and returns text. A developer can therefore pass it a screenshot together with a written question and receive a written answer. The model is a legacy one, identified on the Claude API as `claude-fable-5`.